**CI idea: verify our sample screenshots won't be shrunk by Claude, without generating any responses. Feasible?**

Yes, if you embed the images. Claude's Token counting endpoint honors the `transformations` field, so send each screenshot as base64 with `"transformations": { "oversized_image": "error" }`. An image that would be resized is rejected exactly as the Messages API would reject it, and no inference runs.

Hosted images can't be tested this way. Token counting rejects images supplied by URL or file ID rather than fetching them, so a marked image from those sources is checked only when you make the Messages call. Also note that passing the count doesn't prove an image is within the Messages API's request limits.